A board member at a community helpline hears that staff want to start using AI. She pictures a frightened caller being greeted by software and asks whether any crisis organization has drawn a clear line on this.

RAINN, the Rape, Abuse & Incest National Network, has drawn one. As it adopted Claude across its operations, its guiding principle was that AI's role is to connect survivors with human support faster, not to replace people. CTO William Bondurant put it this way in a Q&A with Anthropic: "We're not putting a bot up to triage people. Our mission is to put a survivor in contact with a trained human. Everything Claude does at RAINN is on the way to that connection, not in place of it." In practice, RAINN's engineers use Claude Code to build channels such as its Signal integration, and trained support specialists handle the conversations.